**Tally plugin for Claude: how many tools, and which ones deal with the form as a whole?**

The plugin's listing in the Claude marketplace shows 24 tools. Seven of them are named for whole forms, workspaces or settings:

- `create_new_form`
- `load_form`
- `list_forms`
- `list_workspaces`
- `publish_form`
- `set_form_title`
- `update_settings`

Going by the names, these cover creating, loading, listing, titling and publishing a form, listing workspaces, and updating settings. The other 17 of the 24 include tools named for blocks, pages and questions, along with others such as `apply_logic` and `fetch_submissions`.